Stray markdown characters like `#`, `##` and `**` must not show up in a finished equity research report that Claude assembles as a .docx file. The document instead uses Calibri, Arial or a similar professional font, places its charts and tables inline with the surrounding text, breaks between major sections, and carries headers and footers with page numbers. All of these are formatting requirements from Task 5, the report assembly step of the initiating-coverage skill in the anthropics/financial-services repository from Anthropic.